**My script authenticates with an OAuth token. Can it edit any federation rule and set whatever scope it likes, including `org:admin`?**

Not necessarily. With an OAuth token, the Claude API's beta Update Federation Rule endpoint lets you manage rules whose `oauth_scope` is `workspace:developer` or `workspace:inference`, and it lets you set `oauth_scope` to those values. For other scopes, such as `org:admin`, you may need a Console session.

The `oauth_scope` body parameter replaces the space-separated OAuth scopes granted on the tokens that the rule mints, so the value you send takes the place of the old one. A body that switches a rule to inference access looks like this:

```json
{"oauth_scope": "workspace:inference"}
```

The token that makes the call must itself have the `org:admin` scope.